**MCP prompts and the server author's role**

MCP prompts, the instruction templates that a Model Context Protocol server provides to clients, place the prompt-writing effort on the server's author. The author spends the time to craft, test and evaluate each prompt until it works consistently across different scenarios. Users then draw on that expertise when working with Claude, and they do not need to become prompt engineering experts themselves.